The media WebSocket is Phase 2 of a Zoom RTMS connection and acts as its data plane, carrying the actual audio, video, transcript, chat and screen share data. The Zoom plugin's RTMS reference in anthropics/knowledge-work-plugins assigns it three responsibilities. The first is media configuration, meaning audio/video parameters such as codec, resolution and fps. The second is media streaming, in which the client receives binary media data. The third is the heartbeat that keeps the connection alive.